**Hosted browsers and control of egress**

A hosted browser, meaning one supplied by a browser service provider, changes who controls the network when used with the beta browser toolset in the Claude Python or TypeScript SDK. Egress (the browser's outbound connections) and host isolation are in the provider's hands, and the egress policy you run yourself has no effect there. The request hook in your driver becomes the single check you have on what the browser requests. Learn which destinations the browser's network is able to reach.